**Installing packages while analyzing a file in Chat**

Lena, a financial analyst, uploads a spreadsheet in Chat and asks for an analysis that needs an extra package. The install fails because the sandbox, the isolated space where the analysis runs, can't reach the network.

Her company uses a third-party (3P) deployment of Claude Desktop, so the administrator can fix it. Claude Desktop v2.42304.0 (2026-10-15) changed Chat's file-analysis sandbox (`chatAdvancedFileAnalysisEnabled`) to reach the hosts in `coworkEgressAllowedHosts`, for example to install packages. Before that release it had no network access by default.

The administrator adds the package host to `coworkEgressAllowedHosts`. With no list, or an empty one, the sandbox still has no network access. He should weigh one warning when choosing hosts: as in Cowork, the sandbox's commands run without an approval prompt.